One Claude Messages API call can make several Agent Skills (folders of instructions, scripts, and resources) available at once, say one for spreadsheets and one for PDFs, as long as the total stays at 20 or fewer. That cap applies to each request. The Skills are listed as entries of a `skills` array, and the parameter that holds the array is `container`. The code execution tool must be in `tools` as well. Two Anthropic Skills, written for the Python SDK:

```python
container={
    "skills": [
        {"type": "anthropic", "skill_id": "xlsx", "version": "latest"},
        {"type": "anthropic", "skill_id": "pdf", "version": "latest"},
    ]
}
```